A paraprofessional helping to prepare worksheets sees that the tape diagram on the first problem is missing from the third. He assumes students need a heads-up and drafts a small note in the margin telling them to try this one on their own.

The math reference of Anthropic's `k12-lesson-differentiation` skill tells Claude to leave such notes out. Under rule R6, invisible modifications, scaffold removals are not announced to students. If a scaffold appears on Problem 1 but not on Problem 3, its absence is silent, with no label, aside or comment. The reference gives two examples of what not to print: "(No organizer this time)" and "Try it without the diagram." The scaffold simply does not appear, and students encounter the problem on its own terms.

Following the same rule, he erases the margin note and leaves Problem 3 bare.